Work that starts as an email and ends as a slide deck can pass through four apps without the user restating the task at each step. In Anthropic's example, the email is triaged in Outlook, the memo is drafted in Word, the analysis is built in Excel, and the deck is made from it in PowerPoint. This is possible because a single conversation, with its context, carries across Claude for Outlook, Claude for Word, Claude for Excel, and Claude for PowerPoint.